**What exactly is Anthropic's "EFS"? I saw the acronym and can't tell whether it's a privacy feature or a safety feature.**

It is both. EFS stands for Enterprise Frontier Safeguards, an Anthropic offering that pairs two things. The first is zero data retention, abbreviated ZDR. The second is a set of safeguards for detecting misuse, which Anthropic describes as state-of-the-art. Neither half alone describes the offering: Enterprise Frontier Safeguards is defined by the combination, so it provides zero data retention together with misuse detection. The "state-of-the-art" label is Anthropic's own characterization of those safeguards.